**Am I right that the Zoom Apps SDK notifies the app about itself, for instance when it gets shared or popped out into its own window?**

Yes. The events reference in the partner-built Zoom plugin for Claude groups three such events under app events. `onShareApp` fires when app sharing status changes and provides `isShared`. `onAppPopout` fires when the app is popped out to a separate window or moved back, and provides `isPopout`. `onRunningContextChange` fires when the running context changes, for example when a meeting starts while the app is in the main client, and provides `runningContext`.

```javascript
zoomSdk.addEventListener('onShareApp', (event) => {
  const { isShared } = event;
});

zoomSdk.addEventListener('onAppPopout', (event) => {
  const { isPopout } = event;
});

zoomSdk.addEventListener('onRunningContextChange', (event) => {
  const { runningContext } = event;
});
```

All three need to be in the `capabilities` array of `zoomSdk.config()`, with listeners added after it succeeds.